# Porting checklist: turn-scoped system messages on Amazon Bedrock (`bedrock-runtime`)

Use this list when moving an application that sends `clear_at` from the Claude API to `bedrock-runtime`. The `clear_at: "next_user_message"` field makes a `role: "system"` message turn-scoped: the model receives its text only until a later user message appears. The feature is in beta.

**1. Call InvokeModel.** On `bedrock-runtime`, mid-conversation system messages are available through InvokeModel only, not through Converse.

**2. Move the beta flag into the body.** On the Claude API the flag travels as an HTTP header:

```text
anthropic-beta: mid-conversation-system-clear-at-2026-08-21
```

With InvokeModel it belongs in the request body's `anthropic_beta` array instead. This fragment shows only that field:

```json
{ "anthropic_beta": ["mid-conversation-system-clear-at-2026-08-21"] }
```

An error like `messages.3.clear_at: Extra inputs are not permitted` is what a request gets when the beta flag is missing.

**3. Confirm that caching is switched on.** Appending a system message mid-conversation avoids disturbing a cached prefix, but it never creates a cache entry by itself. A request is cached only if it contains `cache_control`, either as the top-level automatic caching field or as an explicit breakpoint on a content block. If the ported request builder lost that field, no savings exist to protect.

**4. Keep breakpoints off the turn-scoped message.** A helper that marks the last block of the last message will fail when that message is a reminder:

```text
messages.3.content.0: cache_control is not permitted on a turn-scoped system message (clear_at: 'next_user_message')
```

Cleared messages never enter a cache key, so such a breakpoint would have nothing to match. Mark the final block of the user turn before the reminder. Automatic caching needs no such adjustment, because it passes over turn-scoped messages when choosing its breakpoint.